Two administrators at a media company both face a proxy that wants a short-lived token on each connection. Omar has a script that prints a new token whenever it's called. Lena has a background process that keeps overwriting one file with the current token.

The Claude Code self-hosted runner (public beta, Team and Enterprise plans) has a flag for each case, both requiring Claude Code v2.1.238 or later. Each supplies the value of the `Proxy-Authorization` header sent to the egress proxy.

Omar picks `--proxy-authorization-command <command>`, meant for a token generated on demand. The runner runs the shell command and uses its trimmed stdout as the header value, for example `Bearer <token>`.

Lena picks `--proxy-authorization-file <path>`, meant for a token that another process rotates in place. The runner reads the file and uses its trimmed contents. Setting both flags on one runner makes it refuse to start.